On a centrally managed machine, Claude Code can go straight to the **Cloud gateway** sign-in screen without first probing Anthropic's endpoints. That happens when a policy helper, MDM policy, or managed settings file either sets `forceLoginGatewayUrl` and leaves out `forceLoginMethod`, or gives `forceLoginMethod` the value `"gateway"`. An unreadable managed settings source also causes the first-run connectivity check to be skipped, since gateway settings might be inside it. Versions earlier than v2.1.247 probed anyway under this configuration, and setup ended with `Unable to connect to Anthropic services` whenever those endpoints couldn't be reached.